**Checklist before your first real run of the Python orchestration mode example**

Anthropic's example of an orchestration mode (a session switch that has the model fan substantive tasks out to parallel subagents by default) fits in one Python file that calls the Claude API. Work through these checks before starting it.

1. **Unset `DOC_TEST_MODE`.** The variable exists for an automated docs harness that only needs to confirm the file compiles and finishes quickly. When it is set, both loops stop after a single turn and at most 2 subtasks can be queued, so the full orchestration never runs.

2. **Confirm the model and effort.** The file uses `claude-opus-5-6` at `xhigh`. That is a documented effort value, and there is no concealed level above the documented ones to look for. Because effort is set at the top level of each request, you do not need a beta header for it.

3. **Read the bounds.**

```python
MODEL = "claude-opus-5-6"
EFFORT = "xhigh"

REQUEST_TIMEOUT_SECONDS = 600
BASH_TIMEOUT_SECONDS = 60
TOOL_RESULT_MAX_CHARS = 8000
DOC_TEST_MODE = bool(os.environ.get("DOC_TEST_MODE"))
MAX_TOTAL_SUBTASKS = 2 if DOC_TEST_MODE else 200
MAX_SUBAGENT_TURNS = 1 if DOC_TEST_MODE else 15
MAX_MAIN_TURNS = 1 if DOC_TEST_MODE else 30
```

With the test variable unset, a subagent has up to 15 turns and the main loop up to 30. The request timeout is 600 seconds, the bash timeout is 60 seconds, and the limit on a tool result is 8000 characters.

4. **Decide whether the task deserves the spend.** A lone request may spawn many subagent conversations, and that fan-out multiplies token usage. Keep the mode for work that justifies the cost. A quick finish under `DOC_TEST_MODE` involves at most 2 subtasks, whereas a real Workflow call, the example's tool for launching subagents, may queue 200.